**A conversation about cutting requests to the transparency log**

Priya runs an hourly verifier against the Access Transparency transparency log, a beta feature read through the Compliance API. She asked Marco which requests she could drop.

**Priya:** Most runs download the same tiles again. Can I keep them?

**Marco:** The full ones, yes. A tile holds Merkle hashes and an entry bundle holds leaf bytes. Once either is full it never changes, and it arrives with `Cache-Control: private, max-age=604800, immutable`. Partial tiles are different: they come with `Cache-Control: private, no-store`.

**Priya:** Then I could put the full ones behind the office's shared cache.

**Marco:** No. `Cache-Control` includes `private` on every response from these endpoints, and the responses carry `Vary: x-api-key`. Only the client that made the request may cache them.

**Priya:** What about the checkpoint, the signed note with the tree size and root hash? It is small, but I could reuse it for a few runs.

**Marco:** Never cache that one. An old checkpoint hides how large the log is now, so events that were just served appear not to be covered by it. It is `private, no-store`, like proofs, keys and errors.

**Priya:** I do save a checkpoint to disk, though.

**Marco:** That is the last one you verified, kept so that you can demand a consistency proof later. It doesn't stand in for the latest checkpoint.

**Priya:** And the verifier keys? Do I have to call for them every hour?

**Marco:** You can choose. Either fetch `GET /v1/compliance/transparency_log/keys` on each run, or have the verifier hold the key set itself. If it holds the set, it must read that endpoint again as soon as a checkpoint carries a signature whose `key_hash`, the 4-byte key selector, is not among its keys.